Choosing among three coins for a small personal purchase, Hana finds herself flipping between browser tabs and losing track of which number belongs to which coin. She would like them lined up next to each other on the same measures.

The CoinGecko connector for Claude compares 2–4 coins side by side. According to its Claude marketplace listing, the comparison covers price, market cap, FDV and performance. Market cap is a coin's total market value, and FDV stands for fully diluted valuation. Hana's three coins fall inside the 2–4 range, so one comparison covers all of them; five coins would exceed that range. After adding the connector, she names her three coins to Claude and asks to compare them. The connector's tools include compare-coins.